**Where charges for automated pull request work come from**

When an agent reviews, fixes, or checks approvals on a GitHub pull request for a Team or Enterprise organization, the cost is measured in tokens used. That cost is paid from the organization's usage credits, apart from what the plan already includes. This billing model applies to every Claude Ship agent: Code Review, PR Steward, and Claude Approvals.